A record label's release-planning assistant on `claude-fable-5` has one in-house tool plus a file server and a mailing server reached through the MCP connector. For guest collaborators, the developer wants to withdraw the in-house tool, one file operation and everything from the mailing server.

Mid-conversation tool changes (a Messages API beta, enabled with a header such as `inline-tools-2026-09-15`) provide a reference type for each scope. `tool_reference` takes `name` and points at a tool declared in `tools`. `mcp_tool_reference` takes `server_name` and `name` for a single MCP connector tool. `mcp_toolset_reference` takes only `server_name` and covers the whole toolset.

```json
{
  "role": "system",
  "content": [
    {"type": "tool_removal", "tool": {"type": "tool_reference", "name": "set_release_date"}},
    {"type": "tool_removal", "tool": {"type": "mcp_tool_reference", "server_name": "files", "name": "delete_file"}},
    {"type": "tool_removal", "tool": {"type": "mcp_toolset_reference", "server_name": "mailing"}}
  ]
}
```

`tool_addition` blocks use the same three references.